Priya wrote a nightly shell script that starts Claude Code with the `-p` flag. She wants it to build her Mac app, launch it, press each button and save screenshots while she sleeps. The build step works, but Claude never touches the app's windows.

Clicking and viewing the screen is the job of computer use, the built-in `computer-use` MCP server in the Claude Code CLI. It works only in an interactive session. The `-p` flag runs Claude Code in non-interactive mode, where computer use isn't available, so her script can't drive the interface. For the click-through test, Priya starts Claude Code without `-p`, enables `computer-use` in `/mcp`, and asks for the check in the conversation. She also needs macOS 14 or later, a plan that includes computer use and a claude.ai login.